Reviewing a colleague's Model Context Protocol (MCP) server for a running club's sign-ups, Dmitri flags a prompt that asks members for their name and email address. He remembers that some data is banned from in-client forms and assumes these fields are covered.

They are not categorically prohibited. In MCP elicitation, where a server requests information from a user through the client, "sensitive information" means secrets and credentials that grant access or authorize transactions, such as passwords, API keys, access tokens and payment credentials. Those require URL mode. General contact or profile information, like a name, email address or username, falls outside that definition. Whether to request it in form mode is at the server's discretion, subject to the user's ability to review and decline.

The sign-up form can stay as it is. A password field added later would have to move to URL mode.